**Context in a Claude Cowork project**

Context, in a Claude Cowork project, means one or more folders or links that Claude should work from. It is one of the things the user sets up in the project, which is a workspace tied to a specific stream of work. Every conversation in the project has access to those folders and links.